A few minutes is the waiting period in two of the checks for 400 approval errors in Enterprise Frontier Safeguards (EFS) on Claude Platform. Once that time has passed with either of two customer features still `inactive`, the next move is the inactive-feature fix. Once it has passed with both features `active` and requests still refused, the platform should take the problem to its Anthropic account team. The two features are `storage` and `human_review_exemption`.